Before approving anything new, a procurement manager at an asset manager wants a short list. Her team asked for an AI add-on that uses S&P Global data, and she needs to know what it contains and what subscription each piece depends on.

The S&P Global Plugin, found in the `anthropics/financial-services` GitHub repository, contains three skills. Tearsheets generates a one-to-two page company tearsheet as a Word document. Industry Transaction Summaries summarizes recent M&A and deal activity for a sector or a company. Earnings Previews produces a structured preview of an upcoming earnings report. All three draw on S&P Capital IQ data. In the plugin's README, each of the three skills carries the same requirement line: an S&P Global LLM-ready API subscription.